After a network timeout, a site reliability engineer's job fetched the same page of Claude audit events twice, and the security dashboard counted every sign-in double. The fix is in the `id` field of each event from the Claude for Government Compliance API, the read-only feed of administrative activity. These values are stable and unique:

```json
"id": "activity_01js0example000000000000",
"type": "user.signed_in"
```

The collector should deduplicate on `id`, dropping any event whose identifier it has already forwarded. With that check in place, the engineer can retry a failed page, or start a run with a `since` time that overlaps the previous run, without creating duplicate records in the SIEM, the log platform that receives the events.